`ClaudeForFoundationModels`, hosted at `https://github.com/anthropics/ClaudeForFoundationModels`, is the repository and Swift module behind Claude for Foundation Models. This beta package plugs Claude into Foundation Models, Apple's framework for working with language models on Apple platforms. Within that framework, Claude takes the role of a server-side language model: the app sends its requests to the Claude API rather than running the model on the device.